Signups for Priya's language-tutoring app have been flat for weeks, and she does not know the marketing vocabulary to describe what she needs. With the Revnu connector for Claude, she doesn't have to. Requests are made in plain words, and the listing gives two examples: "get us more customers" and "why aren't signups growing?" Priya can type the second one as it stands. Revnu, an AI growth agent, picks up the job with its own memory of her company, her ICP (ideal customer profile, the kind of buyer she is after) and what has worked before. That memory belongs to Revnu. Revnu then does the work and reports back in the same conversation with Claude where she asked.